**Does `computer_20251124` still work on Claude Mythos 5.2? A teammate says yes, it ran fine for her.**

She was probably calling the model through Amazon Bedrock, the only platform where Claude Mythos 5.2 accepts that earlier computer use tool. On every other platform, the Claude API included, a `tools` entry of type `computer_20251124` makes the request fail with a 400 error.

Outside Bedrock, declare the `computer_toolset_20260801` toolset instead. Replacing the type string is only half of the job: your agent loop, the code that runs the model's computer actions and sends results back, also has to be updated for the toolset. Plan both changes together when you move from `claude-mythos-5-1` to `claude-mythos-5-2`.